**Q: I assume I have to upload a PDF for /signature-request to work. My contract lives in our contract system, so do I need to export it first?**

An upload is only one of three options. The /signature-request skill in Anthropic's Legal Productivity Plugin (anthropics/knowledge-work-plugins) accepts the document in these forms:

- **File upload:** a PDF or a DOCX file.
- **URL:** a link to the document in cloud storage or in a CLM (contract lifecycle management system). The skill writes these tools as the placeholders `~~cloud storage` and `~~CLM`.
- **Reference:** a plain-language mention of a recently finalized contract. The skill's own example is "The Acme Corp MSA we finalized yesterday".

For a contract held in your CLM, a link is among the accepted inputs.